A mobile-game studio runs a bot that executes tests and repairs failures. Its author wants a known-good layout for slipping an operator notice into the tool loop. With the Claude Messages API, the notice is a mid-conversation system message, and this order is accepted:

```json
[
  { "role": "user", "content": "Run the test suite and fix any failures." },
  {
    "role": "assistant",
    "content": [{ "type": "tool_use", "id": "toolu_01", "name": "run_tests", "input": {} }]
  },
  {
    "role": "user",
    "content": [
      { "type": "tool_result", "tool_use_id": "toolu_01", "content": "12 passed, 0 failed" }
    ]
  },
  {
    "role": "system",
    "content": "This app received the following while you were working. The release branch is now frozen."
  }
]
```

The request comes first, then Claude's tool call, then the `user` turn whose `tool_use_id` matches `toolu_01`, and the `system` message last. It is valid there because it follows a `user` turn and ends `messages`; swapping the last two entries would produce a 400 error. The introductory sentence matters on Claude Opus 5.6, which might otherwise ignore the text.